`claude plugin list`, run in your shell, prints your installed Claude Code plugins with `Version`, `Scope`, and `Status` lines. It is the same list as the **Installed** tab in `/plugin`, which shows each plugin with its scope. Inside a session, you can also type `/` and look for the plugin's skills, named in the form `/<plugin>:<skill>`.

```bash
claude plugin list
```